**`disable_parallel_tool_use` in the Claude Messages API**

`disable_parallel_tool_use` turns off parallel tool use when set to `true`. Parallel tool use is the API's default, under which a single response might call several tools and so contain several `tool_use` blocks. The field goes inside the `tool_choice` object. Combined with the `auto` type, which models such as Claude Opus 5.6 accept, it limits each response to at most one tool call.

```json
{
  "tool_choice": { "type": "auto", "disable_parallel_tool_use": true }
}
```